An engineer who can assign managed identities in an Azure subscription (or configure Entra Workload Identity on Azure Kubernetes Service) has only part of what linking Azure to the Claude API takes. That person also needs the right to create an app registration with its service principal in the Microsoft Entra tenant, and the right to create federation issuers, federation rules and service accounts in the Claude Console. One value has to be looked up as well: the tenant ID, at **Microsoft Entra ID → Overview → Tenant ID** in the Azure portal. Together these are the prerequisites of Workload Identity Federation (WIF) with Entra.